A hobbyist building a home document scanner project is looking over the tools she might use, and she is curious whether any of them falls under the GPL family of terms or whether they all use other licenses.

The PDF skill's REFERENCE.md in the research-agent demo of the anthropics/claude-agent-sdk-demos repository has a license list with eight entries. Exactly one of them is GPL-licensed: poppler-utils, which appears under the GPL-2 License.

The other seven carry BSD, MIT or Apache terms. The list gives the BSD License for pypdf and reportlab, the MIT License for pdfplumber and pdf-lib, the Apache License for qpdf and pdfjs-dist, and the Apache/BSD License for pypdfium2. Among these eight PDF tools, then, the answer to her question is poppler-utils, with GPL-2.